**Which hostnames must the server certificate cover for an MCP tunnel? One entry per route, or something broader?**

A wildcard is what's required. For MCP tunnels on Claude Platform (research preview), the server certificate's Subject Alternative Name (SAN), the extension that lists the names a certificate covers, must include `*.<tunnel-domain>`. In the manual Docker Compose install, the reference extension file lists both the bare domain and the wildcard, and sets two more extensions:

```bash
cat > data/tls.ext <<EOF
subjectAltName = DNS:${TUNNEL_DOMAIN},DNS:*.${TUNNEL_DOMAIN}
authorityKeyIdentifier = keyid,issuer
extendedKeyUsage = serverAuth
EOF
```

Set `TUNNEL_DOMAIN` to the **Domain** from the Claude Console before running this, so the shell fills it in. Pass the file with `-extfile data/tls.ext` when your CA signs the server certificate through `openssl x509 -req`.